A custom tool may finish running just after a Claude Managed Agents session has reached its spend cap. Its output can still be delivered with `user.custom_tool_result`, because events that resolve in-progress work are accepted at the cap. Three others qualify: `user.tool_result`, `user.tool_confirmation` and `user.interrupt`. All other events are refused, and none of the four resumes the session. Together they are called settle events.